# Code review: resuming a session from Redis with the Claude Agent SDK for Python

This change resumes an earlier agent session through `RedisSessionStore`, the reference Redis adapter for the SDK's `SessionStore` protocol. The adapter is example code copied into the project, and it is not maintained as production code.

```python
import redis.asyncio as redis
from claude_agent_sdk import ClaudeAgentOptions, query

from redis_session_store import RedisSessionStore

# Old transcripts are cleaned up by cleanupPeriodDays.
store = RedisSessionStore(
    client=redis.Redis(host="localhost", port=6379),
    prefix="transcripts",
)

async for message in query(
    prompt="Continue where we left off",
    options=ClaudeAgentOptions(session_store=store),
):
    ...
```

**Blocking: the client lacks `decode_responses=True`.** The adapter calls `json.loads` on every element returned by `LRANGE` and expects `str` rather than `bytes`. The flag is required when the client is created.

**Blocking: no session is being resumed.** The prompt asks to continue, yet the options name no earlier session. Resuming from Redis takes both `session_store` and `resume`.

**The comment is wrong.** The CLI's `cleanupPeriodDays` setting sweeps local-disk transcripts under `CLAUDE_CONFIG_DIR`, and it does so independently of the store. This adapter never expires Redis keys by itself. Please add Redis key expiration or a scheduled sweep on the `transcripts` prefix.

**On explicit removal.** The adapter's `delete()` cascades to subpath lists (the subagent transcripts) and to index entries. It is called only when our code invokes `delete_session_via_store()` from the SDK.

Suggested revision:

```python
store = RedisSessionStore(
    client=redis.Redis(host="localhost", port=6379, decode_responses=True),
    prefix="transcripts",
)

async for message in query(
    prompt="Continue where we left off",
    options=ClaudeAgentOptions(
        session_store=store,
        resume="previous-session-id",
    ),
):
    ...
```